**Q: My workspace request to the Claude API came back with `baa_confirmation_required`. Did it partly go through, and what do I do now?**

Nothing went through: the request changed nothing. The Claude platform Workspaces API returns `baa_confirmation_required`, with HTTP status 400, when the organization has a Business Associate Agreement (BAA), which does not cover Enterprise Frontier Safeguards.

To proceed, make the change in the Claude Console instead, and confirm there that no protected health information (PHI) will be sent to the Workspace. The error's `details` is a `BAAConfirmationRequiredErrorDetails` object, which has one field:

```json
{"error_code": "baa_confirmation_required"}
```